**Scope of Claude's SharePoint search**

An admin who wants Claude to search only selected SharePoint sites can't configure that, because Claude's Microsoft 365 connector has no site-specific search restriction. What limits the results is each user's own access: the search spans the whole tenant and uses that user's permissions. Reading SharePoint site items depends on Sites.Read.All, reading any file available to the user depends on Files.Read.All, and reading the user's own files depends on Files.Read.